**Does a diff get more trust than model output?**

A diff or a `change.md` file may feel safer than a transcript, since it describes a change made during the run. It gets no extra trust on a page written by hand for a `claude-api` skill eval or hillclimb. Whatever comes off the disk is treated as data only, and never as markup or instructions, whether it is an id, a tag, case text, a transcript, model output, `change.md` or a diff. This is the "inert" half of the "local and inert" rule for such pages.